An open-source maintainer named Felipe, on a Pro plan, keeps his project on GitLab. He turned on **Require repository access to view your shared sessions** under **Settings > Privacy**, then shared a Claude Code cloud session with a contributor who has full rights on the GitLab project. The contributor still can't get in.

When a Claude Code session link requires repository access, it won't open if the session's code sits on a Git host such as GitLab or Bitbucket, or if the code was uploaded. The contributor's permissions on GitLab don't change that outcome.

What works is sharing from a different session, one whose repository is on github.com and wasn't uploaded. Felipe's recipient then needs a connected GitHub account that can read the repository if it's private.